A developer calling the Claude API through an Anthropic SDK gets basic retry handling without writing it. When a request fails with a 429 rate limit or a 5xx server error, the SDK resends it automatically with exponential backoff, lengthening the delay between attempts. Two retries are allowed unless the default is changed, and that default is written `max_retries=2`.